**Three uses of `input_examples`**

`input_examples` belongs to a tool definition in the Claude API and supplies example inputs that make the tool's intended use concrete. It serves as a fix in three situations. One is a tool with an overly generic schema that Claude never calls. Another is a call whose parameters have the wrong types. The last is a call with values outside an enum, where the examples should display valid choices.